**The `workspace_role` body parameter**

`workspace_role` is the body parameter of Update Workspace Member, a beta organization endpoint of the Claude API. Its type is `BetaWorkspaceRole`, and its value is the new workspace role for the User named in the request path. A body that gives the User the admin role in the Workspace looks like this:

```json
{
  "workspace_role": "workspace_admin"
}
```